An error result is more useful than a stalled call when an internal Model Context Protocol (MCP) server stops answering a Claude Managed Agents (beta) self-hosted sandbox worker that wraps its tools as custom tools. Putting a time limit on the worker's MCP client produces that outcome for a hung call. In Python, a 60-second limit looks like this:

```python
ClientSession(
    read, write, read_timeout_seconds=timedelta(seconds=60)
)
```

`timedelta` comes from `datetime`, and the argument that sets the limit is `read_timeout_seconds`.